**Walkthrough: revising a water tracker widget in Claude for iOS**

Marco uses a water tracker that Claude made for his iPhone Home Screen. Custom widgets like this are in beta on the Pro, Max, and Ultra plans. He wants a different daily goal.

**Asking for the change.** There are two routes. He can return to the chat where he made the widget and write, "Set the goal to 10." He can also open the widget in Artifacts and type the change in the box at the bottom, which starts a new chat. The same routes serve for repairs, and a widget that fails to load may show "Fix with Claude."

**Receiving the new version.** A new version usually installs by itself. There are two exceptions: when the new version needs more access, and when it changes a widget whose content comes from a scheduled task or a chat. In those cases the widget shows "Update." Marco would tap it and then tap "Allow" or "Update" in the Claude app.

**What the edit uses.** Changing a widget counts toward his plan's usage limits, just as making it did. If he later has the widget ask Claude for answers, each answer counts as well, along with any safety checks that Claude runs on the widget's actions. A widget can ask Claude 30 times a day per device before it can say "Daily limit reached."

**A request from a coworker.** Dana wants the same tracker, so Marco copies its link. The link opens only for him, because widgets can't be shared in the app or on the web. Dana can ask Claude for her own widget.